**Lookup: which hillclimb field holds this piece of data?**

When writing an adapter that emits hillclimb `state.json` (state schema v2), first ask whether a value describes the test case or one attempt at it. Case data belongs on the `Example`. Attempt data belongs on a `RepResult`, the record of a single repetition:

```ts
{
  rep?: number,
  status?: string,
  scores: { [metric_id]: number },
  explanation?: { [metric_id]: string },
  model?: string,
  perf?: { [perf_field_id]: number },
  attachment?: string,
  transcript?: Turn[],
}
```

`scores` alone is non-optional. `rep` is 0-based, and leaving it out means that the array index is used.

| You have | Put it in | Form |
|---|---|---|
| The judge's reasoning for a grade | `RepResult.explanation` | String per metric id |
| Token counts, cost or latency | `RepResult.perf` | Number per perf field id |
| The conversation of one attempt | `RepResult.transcript` | `Turn[]` |
| A screenshot of one attempt's output | `RepResult.attachment` | Relative path as a plain string |
| A file given to the model as input | `Example.attachments` | `Attachment[]` |
| A ticket number or other extra case data | `Example.meta` | `{ [k]: any }` |

The screenshot and input-file rows are easy to confuse. The plural field on `Example` holds input artifacts, which the transcript view places above the first user turn. The singular field on `RepResult` points to output.

File size affects how an `Attachment` reaches the reader. When its `ref` is a path under 2 MB, the build inlines the file as a `data:` URI. A larger file is not inlined and shows as a download chip.